At a library maker night, one visitor says only "set this thing up," while the next says she has brought a Core2. The m5-onboard skill in the cwc-makers plugin handles these two M5Stack owners differently, through the `--variant` option of its `onboard.py` script, which selects the board model for the firmware.

`onboard.py` defaults to `--variant cardputer-adv`, because, according to the skill, the rig it lives on provisions Cardputer-Adv boards overwhelmingly. When a user says nothing about the model, the skill tells Claude to go with that default, since the person is almost certainly holding a Cardputer-Adv. When a user names another board, such as Core2, CoreS3, Basic or Fire, the default won't apply, and Claude is told to pass the matching `--variant` explicitly. A user who says just "Cardputer" without "Adv" is a third case, in which Claude should ask.